A chat bridge that relays a person's messages to a Claude Managed Agents session often receives a second or third message before the agent has replied to the first. The bridge can forward each one without holding it for a response, because the server lines up user events and works through them in order. This server-side behavior is called message queuing.